**What a parent organization's key can't do with tags**

The key of a parent organization is rejected for two operations in the Usage and Cost Analytics API: grouping by project tag and filtering by project tag. Either one returns a `400` error. The fix is a change of credentials: send the request with the Analytics API key that belongs to each child organization. Reports by project and project tag are in beta and use the header `analytics-usage-cost-2026-08-24`.